Structurally, a progress update on the Claude Messages API is a thinking block of its own, placed right before the tool call that it introduces. It holds a short note that a supported model, such as Claude Opus 5.6, writes for the person watching an agent. By default the block comes back with no text, which makes an app that renders only text blocks look silent. Setting `thinking.display` to `"updates"` fills the block in. That setting is in beta and needs the `thinking-display-updates-2026-08-18` beta on each request.